**Workflow of the idea-generation skill**

The idea-generation skill in anthropics/financial-services is organized as five steps taken in order. Step 1 defines the search criteria by asking the user for parameters. Step 2 runs quantitative screens based on the chosen style. Step 3 is a thematic sweep that researches a theme and identifies its beneficiaries. Step 4 presents each idea that passes the screen, and Step 5 delivers the output.